**The `hold_key` browser action**

`hold_key` holds a key or key chord down for a duration and then releases it. It is a member of the browser toolset in the Claude Messages API, with the input type `BrowserHoldKeyInput`. Key names and the "+" chord syntax are the same as for the toolset's `key` action, where "+" combines modifiers with a key (for example "ctrl+a") and common names like "Return" and "Tab" are supported.